**Decision guide: do you need a bucket for Safety Cases and Transcripts?**

In Enterprise Frontier Safeguards (EFS, beta), a workspace on the **Enterprise Frontier Safeguards** card has two storage settings, and only one of them ever involves a yes-or-no choice.

**Sealed Safety Data storage** sets the destination for Sealed Safety Data (encrypted prompts, responses, and model reasoning). It is required, and your own storage is the only option it offers.

**Safety Case and Transcript storage** sets where Anthropic sends Safety Cases and Transcripts, the readable copies of prompts and responses. Whether you can skip it depends on your platform:

| Platform | Safety Case and Transcript storage |
| --- | --- |
| Claude Platform | Optional |
| Claude Platform on AWS | Required by EFS |
| Claude Models on Google Cloud (Anthropic managed) | Required by EFS |

On Claude Platform, three questions help settle the choice.

1. *How will your team get Safety Cases?* With no bucket under the setting, they arrive only if your organization has access to the Safety Cases API. The label **Not copied to your storage** means Anthropic doesn't copy Transcripts and Safety Cases to your storage.
2. *Do you want only one of the two?* That isn't available. Transcripts and Safety Cases share a bucket, and choosing one means choosing the other.
3. *Can the existing bucket serve both settings?* You can select the Sealed Safety Data bucket here too, either at first save or later. An Amazon S3 bucket must be able to receive Transcripts and Safety Cases. For Google Cloud Storage, the Data retention page must show the setting.